The Baton plugin for Claude Code, which keeps tasks and decisions between sessions, includes five skills:

- `baton-doctor` checks that Baton's hooks actually run.
- `baton-inventory` maps existing work into task folders.
- `baton-key` helps the user get and store an OpenRouter key.
- `baton-plan` starts a large or multi-direction task.
- `baton-task` forms a task before any research or action on it.